The `--agents` flag of Claude Code defines subagents as JSON at launch. These CLI-defined subagents exist only for that session and aren't saved to disk, so they are useful for quick testing or automation scripts. A single call can define several, as in this macOS, Linux or WSL example:

```bash
claude --agents '{
  "code-reviewer": {
    "description": "Expert code reviewer. Use proactively after code changes.",
    "prompt": "You are a senior code reviewer. Focus on code quality, security, and best practices.",
    "tools": ["Read", "Grep", "Glob", "Bash"],
    "model": "sonnet"
  },
  "debugger": {
    "description": "Debugging specialist for errors and test failures.",
    "prompt": "You are an expert debugger. Analyze errors, identify root causes, and provide fixes."
  }
}'
```

Windows PowerShell takes the JSON in a here-string (`@'` ... `'@`).